"It ran fine all week, so can we close the ticket?" asks the lead of a ferry timetable assistant. The agent's script calls Claude from inside its restricted cloud machine, and no request has been refused so far.

A clean week does not settle it. On Claude Managed Agents (beta), the Claude API rejects some calls from cloud sandboxes with `limited` networking, and some of those errors reach sandboxes in stages. A call that succeeds now might still need to move. The API also accepts many of the affected calls before December 14, 2026, so present success can simply mean that the date has not arrived.

The team should judge each sandbox call by what it does and which Claude organization owns its API key. Any affected call should move out of the sandbox before December 14, 2026, whether or not it has failed yet.